**Q: Could someone show a complete example of a Python MCP tool that reports progress after each step? I learn better from whole functions.**

This tool, written with the MCP Python SDK, installs a software version on 12 tablets:

```python
from mcp.server.mcpserver import Context

@mcp.tool()
async def install_on_tablets(version: str, ctx: Context) -> str:
    """Install a software version on all 12 tablets."""
    for tablet in range(1, 13):  # tablets 1 to 12
        await install(version, tablet)  # takes about a minute
        await ctx.report_progress(tablet)  # send a progress update
    return "All 12 tablets have the new version."
```

Each pass through the loop installs the version on one tablet and then sends a progress update, a short message saying how many tablets are done so far. Those updates arrive about once a minute, which keeps Claude Code from timing out the call. After tablet 12, the function returns its result string.